**If we lose everything and restore from the database dump, do the agents' files come back too?**

*Writing a disaster recovery plan for self-hosted Claude Managed Agents, with the Files API preview enabled.*

They don't. File contents live in the file store, the bucket or directory that you configured for the Files API, and a database backup leaves them out. Your plan needs a separate backup of the store, which you arrange yourself. Add encryption to the same list: the server doesn't encrypt file contents, so encrypting the store is also the operator's job. Both duties apply whichever kind of store you chose.